Before sharing a recipe formulation with a co-packer, a product manager at a food company wonders how long the co-packer must stay quiet, and whether that duty outlasts the agreement itself.

Anthropic's claude-for-legal repository covers this in the nda-review skill of its commercial-legal plugin, under term and survival. The skill tells Claude to check three things in the NDA: the initial term length, the post-term survival period for confidentiality obligations (how long they continue after the term ends), and whether trade secrets are carved out with longer protection. The skill lists categories to check and does not hardcode thresholds, so Claude is to measure each item against the team's playbook position in `~/.claude/plugins/config/claude-for-legal/commercial-legal/CLAUDE.md`. Should the playbook fail to cover one of the three, the instruction is to ask.